**Q: I'm an Owner of our organization. Developers keep their own effort levels in Claude Code settings files. Can I have my default take priority over those?**

You can, for one model. Turn on **Always start with the default model and effort level** at https://claude.ai/admin-settings/models. With that setting on, any default effort level you set as an Owner overrides the level in Claude Code's user, project and local settings. Effort level here means how much Claude reasons before it responds.

The level applies to the organization default model only, so it doesn't govern other models. It also acts at the settings step of Claude Code's precedence order. The `CLAUDE_CODE_EFFORT_LEVEL` environment variable, a level picked in the session, and the `--effort` launch flag all come earlier in that order.